**Scripts in the claude-cookbooks `kubernetes/` directory**

The `kubernetes/` directory of the Claude Agent SDK hosting example in Anthropic's claude-cookbooks repository has three shell scripts at its top level. `kind-quickstart.sh` runs the example locally, end to end, on kind. `teardown.sh` deletes the kind cluster and removes `certs/`. `generate-certs.sh` creates a self-signed certificate authority (CA) and a proxy certificate for the egress proxy, the component through which agent pods reach the Anthropic API.

```
kubernetes/
├── README.md
├── kind-quickstart.sh         # local end-to-end on kind
├── teardown.sh
├── generate-certs.sh          # self-signed CA + proxy cert for egress-proxy
```